A property-management company relies on a live maintenance-dispatch agent built on Claude Managed Agents (beta). The on-call developer wants a security audit but fears that an automated tool might alter the configuration while tenants' requests are flowing in.

The `/claude-api managed-agents-secure` subcommand, part of the `claude-api` skill bundled with Claude Code, makes no changes at all. It compares the agent's settings with the guide "Secure your Managed Agents deployment" and hands back a report with three parts:

* every setting that should change, paired with its recommended value
* the questions that only the developer can answer
* what the skill did not read

Applying the recommendations is left to him, on his own schedule. The third part shows where the check stopped, so he knows what went unexamined. To begin, he supplies the agent's ID after the subcommand or when the skill asks.